An editor at a research boutique must plan layout and review time for a long company write-up that Claude will draft. She needs to know the chapters and how long each should run.

The initiating-coverage skill in the equity-research plugin of Anthropic's financial-services GitHub repository fixes both. Step 7 (Synthesis and Writing) of Task 1 (Company Research) structures the document in nine sections, with these word targets:

1. Company Overview (800-1,200)
2. Company History (800-1,200)
3. Management Team (1,000-1,400)
4. Products & Services (700-1,000)
5. Customers & Go-to-Market (500-700)
6. Industry Overview (800-1,200)
7. Competitive Landscape (700-1,000)
8. Market Opportunity (500-700)
9. Risk Assessment (600-900)

Management Team has the highest target. The skill's quality standards require each section to meet its minimum word count, and the whole document targets 6,000-8,000 words.